**`policy_attestations` on beta user profiles in the Anthropic Ruby SDK**

`policy_attestations` is a field that Anthropic Ruby SDK 2.18.0 (2026-12-07) added to the beta user profiles resource. As of that version, reading or writing it required the caller to pass this beta value:

```
platform-efs-attestation-2026-11-05
```

Each value in the field is an object, or null to withdraw it. The resource's eligibility list methods (list, retrieve, download) send the beta value themselves, so those calls need nothing extra.